A school district's timetable assistant takes several minutes to solve a schedule. A vice principal adds "Room 204 is closed on Fridays" in the meantime, and the note disappears from the history.

The assistant is based on Anthropic's async tool loop tutorial for the Claude Messages API, which sends one user message at the start. Its results helper expects only results in the last message and rebuilds that message. To accept more messages, the application stores the user's text apart from the results. The helper then builds each `user` message, with the text after the results.

Waiting needs a change too. The loop waits in a hold, when it leaves Claude's `wait` call unanswered until a running call finishes or a limit passes, and it waits after Claude ends its turn. A new user message should end either kind. The guidance on answering wait calls and on continuing after a turn ends says what to send.